Does an Organization Admin have to run AWS commands personally to connect an Amazon S3 bucket for Enterprise Frontier Safeguards (beta) customer-owned storage? No. The work can be split between two people. The admin collects the setup file and commands in the Claude Console and passes them on, and a second person runs the file in AWS. Once that run is complete, the admin verifies the result by clicking **Test setup** in the **Connect storage** dialog.